**Q: When I resume an old Claude Code conversation and send a message before an MCP server has finished connecting, will the tool list shift once it comes up?**

Not if the transcript recorded that server's tools. This matters for conversations whose tools load into the prefix, the start of the request that prompt caching matches, instead of being deferred by tool search. There, a change in tool definitions invalidates the cache.

On resume, a server can still be connecting when the first request is sent. If the conversation's transcript holds that server's tool definitions, Claude Code includes them in the request as recorded. When the server then completes its connection and offers the same tools, the definitions don't change.